**Q: I'm the admin rolling out Anthropic's knowledge-work-plugins sales plugin. How do I limit what it can do, and does blocking CRM writes break the skills?**

Use connector permissions, which are where your team controls what runs. A connector links the plugin to a tool such as a CRM or email, and each connector can allow, ask or block each of its tools. The plugin's README says the skills never go beyond those settings.

Blocking a write tool doesn't break a skill. The skill keeps working and hands the person a checklist to apply by hand, so a rep still gets the list of changes and enters them personally.